**An MCP server fronts our database, and it isn't exposed to the internet. I was told step one is moving the agent to a self-hosted sandbox. True?**

No, that step isn't required. Claude Managed Agents (beta) lets a session that runs in Anthropic's cloud sandboxes connect to a private MCP server through an MCP tunnel, the feature that controls how Anthropic reaches MCP servers in your network. A server placed in front of a database is the kind of case a tunnel covers, and so is one in front of an internal API behind your firewall.

Self-hosted sandboxes address a different question, namely where the agent's code runs. If reaching the database's MCP server is your only goal, the cloud sandbox plus a tunnel does it.